**Custom subagents in Claude Code**

A custom subagent is a subagent you define yourself in Claude Code, in addition to the built-in ones. A subagent is a specialized AI assistant that does a task in its own context and returns a summary. A custom one can have its own prompt, tool restrictions, permission modes, hooks, and skills. Define one when you keep spawning the same kind of worker with the same instructions. The definition is a Markdown file with YAML frontmatter:

```markdown
---
name: code-improver
description: Scans files and suggests improvements for readability, performance, and best practices. Use after writing or modifying code.
tools: Read, Grep, Glob
model: sonnet
---

You are a code improvement specialist. For each issue you find, explain
the problem, show the current code, and provide an improved version.
```